**Q: What regulatory items belong in the architecture of an AI agent built for a bank?**

Anthropic's article "Building AI agents for financial services," published October 30, 2025, lists three regulatory considerations that need to be part of the agent's architecture:

- SOC 2 and PCI DSS compliance for AI data processing workflows
- Evidence-based validation of risk assessment accuracy
- Documentation requirements for AI decision audit trails

The article introduces these as "some" of the considerations, so the list is not presented as complete. The first item concerns how the agent's workflows process data. The second asks for evidence that the agent's risk assessments are accurate, and the third concerns the records that document the decisions an AI makes.